**Q: We've run MCP servers with Claude Code for a while, and for some jobs I'd rather Claude just hold still until the result is in. Can I turn off the backgrounding?**

You can. Set `CLAUDE_CODE_DISABLE_MCP_TASK_BACKGROUND`, and Claude waits for an MCP task instead of having it moved to the background. Without that setting, a tool call that an MCP server runs as a task goes to the background immediately, Claude keeps working, and the result arrives when the job ends. MCP tasks were announced on Nov 6, 2026, as a public beta in the Claude Code terminal, for servers that support them and are connected on protocol revision 2026-07-28.